**Checklist before merging a version bump of the `Anthropic` C# package**

Use this list when a .NET project changes the version of the Anthropic C# SDK, the client library for the Claude API. Release numbers read major.minor.patch.

1. **Compare the first number of the old and new versions.** If it is unchanged, the bump is a minor or patch upgrade, and requests keep the Claude API version they had. The API version is tied to the release of the major version, so nothing within that major line shifts it.

2. **State the goal of the bump.** If the goal is a newer Claude API version, only an upgrade to a new major version achieves it. A ticket asking for a new API version cannot be closed by a minor or patch update.

3. **Check whether the bump crosses into 13.0.0.** API version `2026-10-21` first appeared in the SDK with that release. A project moving up to it from a lower major version adopts `2026-10-21` in the same step, so consult Anthropic's guidance on migrating to that API version.

4. **For a minor bump, recall the two exceptions.** The package generally keeps to SemVer 2.0.0, the semantic versioning conventions, yet a minor version may include backward-incompatible changes of these kinds:
   - changes to library internals that are technically public but not intended or documented for external use;
   - changes that aren't expected to impact the vast majority of users in practice.

5. **Search the project for use of undocumented SDK members.** Such calls may fall under the first exception.

6. **Run the tests even when step 5 finds nothing.** The second exception speaks of the vast majority, not of everyone, so a few applications may still notice a break after a minor upgrade.